An astronomy agent on Claude Fable 5.1 calls a telescope tool that produces a sky image at each step. The app adds every image as separate content beside the tool's text, then swaps old ones for "[image omitted]". Each swap edits the history, which preserved thinking on the Claude API reports as `media_stripped`: the conversation before a replayed thinking block must stay unchanged.

Place each image inside the `tool_result` of the telescope call that produced it. Server-side context editing (`clear_tool_uses_20250919`, beta `context-management-2025-06-27`) can then clear it later, and the client never has to remove anything.

The developer might consider moving every image to a `file_id`. As a remedy for `media_stripped`, `file_id` is intended only for bytes that would drift, so it is not a general fix for oversized history.